A startup's engineering lead, Nadia, created a new repository this morning and wants Claude reviewing its pull requests. She typed its exact name into the search box of the repository picker and got no match.

As an Owner, she can set up Code Review, Claude Code's reviewer for GitHub pull requests; a Claude Ship admin can too. The **Add a repository** dialog lists a repository only if the Claude GitHub App can access it. To fix that, she clicks **Install GitHub App** and gives the app access to the new repository.

Where that control sits depends on what the dialog shows. When no repositories are listed, **Install GitHub App** is a button in the dialog. Otherwise it's at the bottom of the dialog's GitHub organization filter menu. Nadia's older repositories do appear, so she opens the filter menu.